**How to read the idle event that follows your answer to a waiting call**

These steps apply to Claude Managed Agents (beta, header `managed-agents-2026-04-01`) in sessions with async tools, where the agent runs scripts and the scripts call tools. A call can wait on you, such as a custom tool call that your code answers, and the thread then idles with `requires_action`.

Sending an answer or a message makes the server start the thread again, and that moment can fail. The failure to plan for is an `exhausted` error from outside a model request. An `exhausted` error is a `session.error` event whose `retry_status` has the type `exhausted`. On the primary thread, this is the single kind of stop at which your next message ends scripts. It can also hit any thread while the server starts to run it again, and different rules then apply.

1. **Record which calls still wait on you** each time you send an answer or a message.
2. **Watch for a `session.error` event** with the `exhausted` retry type right after you send.
3. **Read the reason on the next idle event.**
   - `requires_action` again means that the error came while at least one call still waited on you. The scripts remain open.
   - `retries_exhausted` is what you get if you had just answered the final waiting call, or if the server was resuming its work on a `running` thread. Scripts are open despite that reason.
4. **After a repeated `requires_action`, don't treat your input as consumed.** The message or answer that you sent stays unread until the thread receives its next input, such as your answer to a remaining call.

In the Java and PHP SDKs the retry field is `retryStatus`, and in C# and Go it is `RetryStatus`.